**Where a prompt's name, description and arguments come from**

A prompt on an MCP server has a name, a description and arguments that a person supplies on each run. With the MCP Python SDK, all three are taken from ordinary Python code. To set the name, name the function. To set the description, write the triple-quoted docstring. To add an argument, add a parameter. So `def book_team_meeting(day: str) -> str:` yields a prompt called `book_team_meeting` that asks for `day`, once the function has `@mcp.prompt()` on the line above it.